The `limit` query parameter sets the page size on a Claude apps gateway's spend-limit admin endpoints and accepts values from 1 to 1000. Its default depends on the endpoint. `/v1/organizations/spend_limits/audit` uses 100, while `/v1/organizations/spend_limits` and `/v1/organizations/spend_limits/effective` both use 20. This request asks for the largest allowed page of configured caps:

```
GET /v1/organizations/spend_limits?limit=1000
```